`metadata.user_id` is sent by a self-hosted Claude Managed Agents server to three kinds of targets: the Claude API, Microsoft Foundry, and model gateways that accept the same requests as the Claude API. On those paths, a proxy or gateway of your own must accept this request-body field. If it rejects the field, every model call fails. The server never includes it for Amazon Bedrock, for Claude Models on Google Cloud (Google managed), or for a gateway that takes another request format.